**Permitted fallback models and the declining model's reasoning**

Permitted fallback models, the Claude models allowed to take over a refused request, cannot read the thinking of the model that declined. Each one answers without that reasoning. The Claude API removes any thinking block that a model can't read, raises no error for it and leaves it off the bill. With server-side fallback or client-side fallback, earlier `thinking` and `redacted_thinking` blocks are managed for you.